**House Rules for Request Builders on Claude Mythos 5.1**

These conventions apply to any code that assembles Claude API requests for Claude Mythos 5.1, a model with preserved thinking. Every `thinking` block's `signature` records the `system` prompt, the set of `tools` and the messages that came before it. If a replayed block no longer matches, the API returns a 400 error by default, or the reasoning is lost under the opt-in `drop_block` behavior.

**Rule 1: Tools leave by announcement.** Withdraw a tool with `tool_removal` and keep its entry in `tools`. Deleting the entry changes the tool set, which is a break. Bring in a new tool with `tool_addition`, the matching append-only form.

**Rule 2: A tool's definition is frozen once sent.** Rebuilding a same-name tool's description or schema partway through a conversation breaks the check. Exactly one append-only route exists: the `inline-tools-2026-09-15` beta, under which a `tool_addition` carries the new definition for that name.

**Rule 3: Without that beta, choose between two options.** Either publish the revised text under a different tool name, or resend the original bytes for as long as the conversation lasts and accept that the definition is stale.

**Rule 4: Changing values are never rewritten in place.** The remedy depends on where the value lives.
- A date, counter or live state rendered into the system prompt on each request is accidental (Tier 1). Take the re-rendering out.
- State near the end of the transcript that gets re-rendered every turn is fixable (Tier 2). Add it as new turns.
- A pinned document rewritten each turn is recurring (Tier 3). Measure how much reasoning is dropped, then decide.